"Which audiences can I pick from, and what time zones does this platform accept?" asks a junior account coordinator who is planning his first Realize campaign. Questions of that shape go to `discovery`, a component of the Realize Plugin in the Claude plugin marketplace. It looks up Realize targeting metadata, audiences, publishers, conversion rules, time zones and CTA types. The plugin's listing names two occasions for it: when the user asks "what X is available", and when the user needs an opaque ID, meaning an identifier whose value doesn't reveal what it stands for. The coordinator's questions about audiences and time zones fit the first case. Should he later need such an ID for something he has looked up, `discovery` is again the component meant for it.